`@Generable` marks a Swift type that Claude can fill in when called through Apple's Foundation Models framework with the beta Claude for Foundation Models package. Fields may carry `@Guide(description:)`. Pass the type as `generating:`, and the model returns a value of that type through structured outputs.

```swift
@Generable
struct Trip {
  @Guide(description: "Destination city") var destination: String
  @Guide(description: "Length in days") var days: Int
}

let response = try await session.respond(to: "Plan a trip to Tokyo.", generating: Trip.self)
print(response.content.destination)
```